**Questions and answers about the Lovable plugin for Claude Code**

*What is it for?*
It links Claude Code to Lovable's AI-powered app builder. With it, full-stack Lovable apps can be built, iterated on, deployed and managed from inside Claude Code.

*Where is it listed?*
It has a listing in the Claude plugin marketplace on claude.com.

*Which commands does it add?*
Three main slash commands cover the most common workflows. New apps are created with `/lovable:build`. Change requests go to existing projects through `/lovable:iterate`. A project's Cloud Postgres database is managed with `/lovable:db`.

*What happens when `/lovable:build` runs?*
The command takes a description of an app, such as "build me a project tracker with a Kanban board", and creates a new Lovable project from it. It monitors the build as it proceeds.

*Does `/lovable:build` always put the app online?*
No. Deployment to a public URL is an optional step of that command.

*Must every request start with a slash command?*
Slash commands are not the only way in. Requests can be phrased in natural language, and the plugin's tools handle them. "deploy my Lovable project" is one such request, and "check the database status for my app" is another. Neither names a command.